**Any website**, a value of **Which sites to allow** on individual Claude plans, is the broadest network setting for shell commands in a Cowork task. Its counterpart on Team and Enterprise plans is **All domains** under **Domain allowlist**, which the admin sets for the organization. Either value lets shell commands reach any host. The exception is an organization that has applied the HIPAA configuration, where that unrestricted access doesn't hold.